The Dropbox plugin for Claude moves content in two directions. Reading inward, it lets Claude open and summarize the content of files, limited to supported files. Writing outward, it lets Claude save generated content and outputs directly back to the user's Dropbox. One sample request from the plugin's listing shows the reading side: "Summarize this Dropbox file and tell me when it was last modified."